**What does "safety screening metadata" contain? I'd like to know whether it includes our prompts, and what happens to it if we revoke our key.**

It doesn't contain conversation content. Safety screening metadata is made up of records derived from Anthropic's automated safety scans, such as pattern identifiers and match indicators.

Revoking your customer-managed encryption key (CMEK) doesn't make it unreadable. Anthropic retains this metadata under Anthropic-managed encryption rather than under your key, so it stays readable after revocation. Anthropic may also preserve specific records under its own encryption in three narrow cases: legally required retention, exigent risk of serious harm, and violations of Section D.4 of the Commercial Terms of Service or equivalent terms in your other applicable agreement.